A team lead, an enablement or operations owner, or IT may be the party that gets your Claude Cowork plugin in front of colleagues. Which one it is depends on who owns your organization's private marketplace, the catalog of plugins your company has approved. You take the finished bundle of skills to that owner, and the owner publishes it. In practice, this hand-off from builder to marketplace owner is what distributing a plugin in an organization means.